**Fields on a file attachment from the Compliance API's project attachments list?**

When you call `GET /v1/compliance/apps/projects/{project_id}/attachments` in the Claude Compliance API, each attached binary file appears as a `ProjectFile` object with seven fields:

- `type`: `"project_file"`
- `id`: the opaque file identifier, such as `claude_file_abcd`
- `created_at`: the creation timestamp in RFC 3339 format
- `filename`: the display name, such as `document.pdf`
- `md5`: a string or null
- `mime_type`: a string
- `size_bytes`: a number or null

In a project whose `is_coordinated` is true, `id` starts with `claude_proj_file_` and `filename` is the path from the project's root. The last three fields describe the file's preferred downloadable variant, and the per-file `/metadata` endpoint has their authoritative values.